Docfarm, a plugin in the Claude marketplace that hosts documents as shareable links, tracks engagement on those links. According to its listing, the person who shares a document can see three things: who opens the link, the total number of page views, and how much time readers spend on each section of the document.